The Local Falcon MCP server, which connects Claude to a user's Local Falcon account, includes two tools for locations: `listAllLocalFalconLocations` and `getLocalFalconGoogleBusinessLocations`. They sit in the plugin's Claude marketplace tool list alongside tools for scans, campaigns, reviews analysis, trend reports, and Falcon Guard, the feature that monitors Google Business Profiles for unwanted changes.